**Troubleshooting List RBAC Role Permissions**

These entries concern `GET /v1/organizations/rbac_roles/{rbac_role_id}/permissions` in the Claude API, which lists the permissions that the RBAC Role named by `rbac_role_id` grants. Only Claude Enterprise organizations have access to the RBAC Roles API.

**The request fails with HTTP 404.** Look at `error.details.error_code` in the response body. The value `rbac_role_not_found` means that no RBAC Role with that ID was found, so check the ID in the path.

**The request fails with HTTP 400.** Two endpoint-specific codes share this status, `organization_type_not_supported` and `parent_organization_required`. Read `error.details.error_code` to tell them apart. The endpoint can also return the general HTTP errors, so keep a fallback for other failures.

**Only 20 permissions come back.** That is the default page size. Set the `limit` query parameter to any value from 1 to 1000, and follow the pagination cursor for the remainder.

**A `tool_name` looks like a short prefix followed by a hash.** On a `connector_tool` resource, `tool_name` normally holds the tool's published name. If that name has characters outside `[a-zA-Z0-9_-]`, or collides with a reserved form, the server encodes it as `{prefix}_{32-hex}`: a shortened readable prefix of the name plus a hash. The encoded form is stable, but the published name cannot be recovered from it.

**Most `scope` values do not match the OAuth scopes you expected.** The `scope` field of a `connector_scope` resource is encoded under the same rule as `tool_name`. OAuth scopes routinely contain `:` and `/`, which fall outside the allowed characters, so encoded scopes are the usual case and not a sign of a fault.